**Q: Security review question on MCP Events: is there a separate identity for subscriptions, and can we trust what's inside an event?**

There is no separate identity, and the contents should not be trusted. Under SEP-3415 (created 2026-10-05), which defines the Events extension for Model Context Protocol revision `2026-07-28` and later, authorization relies on the same MCP principal that tools use. Event payloads are classed as untrusted data, in the same category as tool results. If your agent subscribes to Slack messages, for instance, the text delivered in each event deserves the handling you already give to whatever a tool call returns.